"If I clear out my chats, is everything I typed wiped from Anthropic?" Marguerite, an office administrator at an architecture studio on a Claude Team plan, got this question from a colleague and was about to answer yes in the staff onboarding guide she was writing.

The accurate answer separates two things. The first is the conversation history: Claude Team and Enterprise plans keep prompts and conversations in the product so users can see them, and deleting a chat removes it from that visible history. The second is backend retention: Anthropic also retains data sent through Team and Enterprise plans in its backend systems, apart from what appears on screen. Marguerite's guide should therefore describe chat deletion as clearing the visible history, and point readers to Anthropic's separate description of backend retention for how that data is handled.